Every night a file is supposed to drop into a shared folder, and a scheduler plans his week from it. One day he notices the figures have not changed in a while, yet nobody received an alert.

The custom-connector skill in Claude for Manufacturing describes this as the way a tier 7 connector fails. In the skill's table of failure modes by numbered tier, the tier 7 entry is an export that stops landing, silently, with no error anywhere. The table adds that this is exactly why the freshness check in `data-consolidate`, another skill in the plugin, exists. Claude is to state this failure mode before handing over a tier 7 connector, so the scheduler knows a stopped export will not announce itself.